**What edge cases should my timeline component cover when it shows Claude's notes beside each tool call?**

Plan for three cases per tool call. The notes are progress updates (beta), which supported models such as Claude Opus 5.6 return through the Claude API as `thinking` blocks placed just before a tool call.

- **One update with text.** Display it. A tool call never has more than 1 update before it, so a single slot is enough.
- **No update.** Claude is free to skip any update, so the row has to look fine with only the tool call.
- **An empty update.** This can happen with every thinking `display` value, including `"updates"` with the `thinking-display-updates-2026-08-18` beta. Show nothing for it.